**My understanding is that the Realize Plugin for Claude can pause a campaign as well as report on it. True?**

That's true. The Realize Plugin, listed in the Claude plugin marketplace, includes a component named manage-campaigns that makes changes through the Realize MCP write tools. It creates and updates Realize campaigns, native and display items, and account-level conversion rules. The component activates on any write-intent request, meaning a request to change something rather than read it, such as create, edit or pause/resume. Asking to pause a campaign is one of those requests, and so is asking to resume it later.